**Our HTTP client hardcodes the workspace into every URL. Is that safe for the admin-style calls too?**

Not for all of them. On Claude Models on Google Cloud (Anthropic managed), five groups of calls go to the base URL without the workspace:

1. The workspace endpoints
2. The usage and cost endpoints
3. The rate limit endpoints
4. The Activity Feed, read through the API
5. The Safety Cases API (beta)

Give your client a second base URL that leaves the workspace out, and route those calls through it. Check permissions while you're there: among the three predefined IAM roles, only `roles/claude.admin` allows the usage, cost, and Safety Cases API calls.